Claude Code users keep one design workflow unchanged after the standalone Claude Design site shuts on December 14, 2026: creating new designs as artifacts in Claude with `/design`. What ends is reading or changing standalone projects, whether through the site's MCP server, a `/design-login` sign-in or `/design-sync`. To get a design system published to Claude, run Claude Code 2.1.329 or newer on your own computer and use `/design-sync`.